Tomás joined a retailer's analytics team last week. His predecessors left plenty of work in Omni, and he would rather find it than rebuild it. Since he already uses Claude, he asks whether there is a way to look through the team's existing material from there.

Omni Analytics, a plugin in the Claude marketplace, says in its listing that users can "explore the content your team already built." Among the 24 tools it lists, four have names that refer to content, documents and folders: `searchContent`, `listDocuments`, `listDocumentQueries` and `getFolder`. The listing supplies these names without parameters or descriptions, so it tells Tomás that the tools exist and how they are spelled. He can add the plugin through the "Add to Claude" link on the Omni Analytics page.